**Agents in Claude Code plugins**

Agents, as the agent-development skill in Anthropic's plugin-dev toolkit defines them for Claude Code plugins, are "autonomous subprocesses that handle complex, multi-step tasks independently." The skill sets them apart from commands, another kind of plugin component, with a single rule: "Agents are FOR autonomous work, commands are FOR user-initiated actions." An agent therefore carries a task through its steps on its own, while a command is something the user starts.